**I want to compare as many models as I can at fast speed without juggling platforms. Which one gives the widest selection?**

To cover every model whose fast mode status is available, use Claude Models on Google Cloud (Anthropic managed). It is the one platform where the Messages API offers fast mode, Claude's faster output option, for all four of Claude Fable 5.2, Claude Mythos 5.2, Claude Opus 5.6 and Claude Opus 5.5. Set `speed: "fast"` on each request.

Its sibling, Claude Models on Google Cloud (Google managed), offers the same set minus Claude Opus 5.5. The Claude API lacks Claude Opus 5.6, although it adds Claude Opus 5 in research preview, a model that neither Google Cloud platform lists for fast mode.